**Worked Example: A Planning Session with the Asana Plugin for Claude Code**

Consider a developer who has the Asana plugin from the Claude plugin marketplace and has already connected an Asana account. The plugin is a project management integration that joins Claude Code to Asana's V2 MCP (Model Context Protocol) server at https://mcp.asana.com/v2/mcp, the service through which Claude Code creates and manages tasks, searches projects, updates assignments and tracks progress. The developer works through the four example prompts in the plugin's listing, each written in natural language.

The session opens with "Find all my incomplete tasks due this week", a request about the developer's own unfinished work. Next comes "Show me the status of the Q2 Planning project", which matches the capability the listing calls project tracking and status updates.

To see how a project is divided, the developer types "List all sections in the Product Launch project". Section management is the listed capability closest to this request. Finally, a new piece of work needs recording, so the developer enters "Create a new task in the Marketing project assigned to me". That single sentence involves task creation and management as well as an assignment.

The four prompts do not exhaust the plugin. Its listing also counts user and team organization, goal updates and typeahead search among the key capabilities, and it states that the plugin can manage assignments and search across workspaces.